**Why a new Claude Code session doesn't ask before every command**

A user who opens a new Claude Code session in the terminal or in VS Code will see commands execute with no approval step for each one. The same session still stops dramatic operations, such as force pushing over another person's work or deploying to production. Both behaviors come from auto mode, the mode in which new terminal and VS Code sessions of Claude Code begin.